**List Plugin Versions and Get Plugin Version (Claude API, beta)**

List Plugin Versions and Get Plugin Version are the Claude API's beta endpoints for reading the versions of a Plugin. List Plugin Versions lists a Plugin's versions, newest first. Get Plugin Version retrieves one version by its ID, or the Plugin's newest version. Both are `GET` requests beneath the Plugin's own path.

```http
GET /v1/organizations/plugins/{plugin_id}/versions
GET /v1/organizations/plugins/{plugin_id}/versions/{version}
```